The evidence that detached workspaces have finished writing to your Google Cloud bucket is the content of `slab/`. Under the Enterprise Frontier Safeguards (EFS) beta, issue test requests free of sensitive data from every workspace, then keep listing the folder with `--recursive --long` until nothing new shows up:

```bash
gcloud storage ls gs://acme-claude-retention/8a3f2c1e-5b7d-4e9a-a1c6-2f4e8d0b7c35/safeguards-data/slab/ --recursive --long
```

Substitute your bucket name and organization ID. Don't depend on the status set by the final detach, `draining` (**Draining** in the Claude Console), because it may show early and carries no end date.